# How Claude Code authenticates to Amazon Bedrock alongside Claude Desktop on 3P

Claude Desktop on 3P is Claude Desktop set up for third-party inference. With Amazon Bedrock as the provider, the way Claude Code gets its credentials depends on the authentication approach and on where Claude Code runs.

**Sessions started from the app, with identity provider sign-in.** In this approach (Claude Desktop 2.7032.0 or later), users sign in with an OpenID Connect provider and a proxy fronts Amazon Bedrock. A Claude Code session launched from the app gets the user's token as `AWS_BEARER_TOKEN_BEDROCK` and uses the proxy URL that the app uses.

**The terminal, with identity provider sign-in.** Sign-in runs through the browser unless `inferenceIdpAuthFlow` is `broker`, which selects the OS identity broker and works only for Microsoft Entra ID. The choice affects organizations that manage the configuration from the Enterprise Admin Console and whose developers sign in to the organization from Claude Code in the terminal:

- With a flow other than `broker`, the administrator adds a second redirect URI before developers use Claude Code 2.1.336 or later.
- With `broker`, Claude Code in the terminal can't use the proxy until the administrator allows browser sign-in. The steps for allowing it include adding the redirect URI.

**SSH remote sessions, with a named profile.** Here `inferenceBedrockProfile` names an AWS profile, and Claude Code's sign-in takes place on the remote host, not on the user's device. Every host needs a profile that carries the same name. If the device uses `claude-desktop`, each host defines `claude-desktop` too, and users sign in to it on the host when the profile requires a sign-in.